**Can I approve a call the server already refused?**

No. Suppose an agent in Claude Managed Agents (beta) tries the `bash` command `rm -rf /workspace/reports` and the server, evaluating it as high-risk, denies it. Sending `user.tool_confirmation` with `"result": "allow"` for that event does not make the command run. The API rejects the request with a 400 error. The limit holds for any call the server denied while evaluating under the `auto` permission policy.